**How to Build a Project Tracker and Leadership Summary in Claude.ai**

**1. Connect your tools and switch them on.** Connect Google Drive, Gmail, Google Calendar and Slack to Claude. Then check that each one is toggled on in the chat bar settings. With both steps done, Claude can access your email threads, Drive file updates, calendar events and Slack conversations.

**2. Say exactly where to look.** A good tracker prompt is specific about its sources. Give the time window, search term, channel and folder by name:

```
I need to consolidate project status from multiple sources into a task tracker.

Pull information from:
- Gmail (past 2 weeks, search "Project Hermes")
- Slack #hermes-sprint channel
- Google Drive "Project Hermes" folder
- Recent calendar meetings
```

**3. Say exactly what to track.** List the fields that every task needs, and spell out the status values:

```
For each task, I need to see:
- Who owns it and what they're working on
- Current status (not started, in progress, blocked, done)
- Any blockers and how long they've been stuck
- Notes from their updates about plans and challenges
```

Send both parts in one message. Claude searches the connected tools and assembles the results into a single tracker.

**4. Condense the tracker for leadership.** Continue the conversation and ask Claude to generate an executive summary from the data it has gathered:

```
Using the task tracker data, create a one-page status report for
leadership. Include: overall progress percentage, number of blockers,
which workstreams are at risk, and top 3 items that need executive attention.
```

Replace "Project Hermes" and #hermes-sprint with your own project name and channel.